Exposing the commerce-agents storefront tools beyond the loopback address requires an authenticating gateway of your own in front of the MCP server, and you have to declare that it is there. Until you do, storefront-mcp-server in `anthropics/commerce-agents` refuses any host other than loopback. The module referenced for this rule is `commerce_common.mcp_server`, and the declaration is made by setting `STOREFRONT_MCP_UNSAFE_ALLOW_NO_AUTH=1`.